**Read and Edit deny rules on unanalyzable Bash lines in Claude Code 2.1.273**

Read and Edit deny rules stopped being checked against certain Bash lines in Claude Code 2.1.273 (September 15, 2026). The lines in question were those the permission checker can't analyze, such as `eval` and `env -C`. Version 2.1.268 had introduced that check, and 2.1.273 reverted it. After the revert, a command like the following prompted for permission again rather than being denied:

```bash
time -p make build
```